A workspace name, a support ticket, billing data, and a user's name, email, or phone number have something in common for a HIPAA-enabled Claude API organization: none is expected to hold individually identifiable health information. That expectation applies under the Business Associate Agreement (BAA) signed with Anthropic for HIPAA readiness. Protected health information (PHI) is instead expected in places such as prompts, Claude's responses, and attached images or PDFs.